A developer at a greenhouse-automation firm never wrote any deletion code, yet objects in the Amazon S3 bucket linked to the firm's Claude workspace now carry delete markers. He wants to know who put them there.

On Claude Platform, with customer-owned storage for Enterprise Frontier Safeguards (EFS, in beta), Anthropic deletes objects under `slab/` and `media/` through the maintenance role, one of the bucket's IAM roles. An object under `slab/` is deleted only after everything in it has passed its retention period.

The markers appear because the bucket keeps versions. A delete by the maintenance role adds a delete marker and leaves the old version in place. The lifecycle rules permanently delete that version at least 3 days later and then remove the marker.